**A colleague told me that with Claude Desktop on Google Cloud's Agent Platform, Anthropic can never read our conversations, whatever we switch on. True?**

That overstates it. Normally, Claude Desktop on third-party (3P), the mode that sends inference through a provider you configure, does not send user data, prompts, or completions to Anthropic when it runs on Google Cloud's Agent Platform. That is why Anthropic does not interact with protected health information (PHI) uploaded there.

Data sharing is the exception. Once your organization turns it on for a Claude model, Anthropic has access to your users' prompts to that model and to the responses it returns. Some models, such as Claude Opus 5.6, require data sharing unless your Google Cloud project is approved to use them with zero data retention.